The first legal hire at a young company has no written policy on who approves what, and she wants to know which facts to have ready when she sets up a legal plugin. In the corporate-legal plugin from Anthropic's anthropics/claude-for-legal repository, Part 1 of `/corporate-legal:cold-start-interview` first asks for an authority document. When none is uploaded, it asks what the company does and then for:

- the company name, or the name to use in outputs
- the industry
- whether it is private, public or a subsidiary of a public company
- the primary jurisdiction of incorporation
- the size of the legal team
- who takes matters that need a more senior sign-off

These questions apply whichever practice-area modules are active. The skill tells Claude to write the answers to `## Company profile` in the plugin config.